**Archive Federation Issuer**

Archive Federation Issuer is the operation in the Claude platform's beta organization API that archives a federation issuer. It is a **POST** request whose path holds the issuer's ID followed by `/archive`:

```
POST /v1/organizations/federation_issuers/{federation_issuer_id}/archive
```

The request requires an OAuth access token with the `org:admin` scope, obtained from `ant auth login --scope org:admin` or from a workload identity federation rule. Admin API keys are not accepted.